**Design note: where Claude Academy search text goes**

Claude Academy's search has two modes. Keyword search matches the words typed. Semantic search matches pages to the meaning of the query, and it relies on Google Cloud, one of Anthropic's service providers.

*Semantic mode.* The interface signals this mode with a line under the search box: "Search finds the most relevant pages for what you're looking for." While that line shows, the text is sent to Google Cloud as it is typed, and the result is used to rank pages. Anthropic neither logs the text nor saves it to a database. The search service does hold recent searches in memory so that repeats are answered faster.

*Keyword mode.* With no such line, the text goes neither to the search service nor to Google Cloud. This happens, for example, when a user is signed in and semantic search isn't available for their organization. Keywords are also the fallback when the service is unavailable.

*Questions to Claude.* A question asked from the search box, or from the Ask Claude button in the corner of the page, is matched to pages the same way, provided semantic search is available for the user's organization.

*AI clients.* Academy also has an MCP tool, `search_academy`, that AI clients can call. Its MCP server is unauthenticated, so wherever the tool ranks by meaning, the searches go to Google Cloud regardless of the user's organization.

The list of Anthropic's service providers is at trust.anthropic.com/subprocessors.